**The `read:academy` scope**

`read:academy` is the scope that an Enterprise Admin API key must carry to call the Admin API endpoint that lists Claude Academy enrollments, the records of members signed up for courses:

```
GET /v1/organizations/academy/enrollments
```

The key must also be active, and it must have been created in claude.ai within the Claude Enterprise organization whose enrollments you're reading. Neither a Console Admin API key nor a Developer API key works with this endpoint.